**Display names on Claude Tag replies in Slack**

The display name on a Claude Tag reply shows which kind of work produced it. **Claude** with nothing after it marks a reply from Claude's ambient presence in the channel, a category that includes unprompted replies. **Claude** followed by a short task description in square brackets marks a reply from a working session, which Claude starts in a thread when a request needs investigation, tools, or a longer exchange. The bracketed text is different for each task, so one thread might show `Claude [debugging a failing deploy]` and another `Claude [summarizing customer feedback]`.